**Cowork side panel on Enterprise plans**

The Cowork side panel is the version of the Claude in Chrome side panel that runs as a Claude Cowork session. For an organization on an Enterprise plan, it appears only after an owner or admin enables two things: Claude in Chrome, and Cowork in the cloud. Until both are on, the side panel uses the classic experience. An Enterprise user who can't find the Cowork side panel should contact their admin.